**I'm new to this project. When Claude drafts a release entry using the claude-agent-sdk-python changelog command, how is it supposed to organize the changes? Does every heading have to show up each time?**

Not every heading is needed. The `generate-changelog` command in the anthropics/claude-agent-sdk-python repository (`.claude/commands/generate-changelog.md`) asks Claude to follow the format already used in CHANGELOG.md, with sections like these:

- Breaking Changes (if any)
- New Features
- Bug Fixes
- Documentation
- Internal/Other changes

Claude is told to include only the sections that are relevant to the actual changes, so a release made up entirely of fixes would have no reason to carry a New Features heading. For style, the instruction is to "Write clear, user-focused descriptions."